Once a reconciliation has turned up a break, an item on which two ledgers disagree, the next question is which transaction or posting caused it. Answering that means starting at the break row, following the audit trail back to the originating entry on each side, and stating what differs and why. The GL Reconciler plugin for Claude provides this root-cause step as a skill named break-trace.